# Troubleshooting: warnings and errors from a prompt stream

**Applies to:** Claude Agent SDK for TypeScript, apps that feed messages to `query()` through a prompt stream or through `Query.streamInput()`.

## The query ends with a `TypeError`

Check whether your stream carries control messages. Version 0.3.346 changed prompt streams and `Query.streamInput()` to refuse them with a `TypeError`, and that error ends a `query()`. Take the control messages out of what you stream.

## A process warning appears and an environment update had no effect

Items of type `update_environment_variables` are handled differently from other control messages in 0.3.346. The SDK skips them and emits a process warning, so the item is not applied.

## A warning appears when earlier turns are replayed

An app that rebuilds a chat by streaming old `assistant` or `compact_boundary` messages relies on behavior that 0.3.345 deprecated. Passing either type to a `query()` prompt stream or to `streamInput()` now warns, and a later release will refuse these messages. Continue the chat with `resume`.

## Unsure whether a streamed message should be marked as human

A message can be sent with this origin:

```ts
origin: { kind: 'human' }
```

Version 0.3.337 changed auto mode, the permission mode that runs a safety check on actions, to read such a message together with the question from Claude that it answers. Set the origin only on text that a person typed. If your code generated the text, for instance a scheduled follow-up or a canned reply, leave the origin off.